A bike-share support bot files repair tickets as JSON and can also issue ride credits through a tool. Its handler parses whatever comes back and acts on it immediately. The developer wants a rule for when a response from Claude Opus 5.6 is safe to use.

The stop reason, which says why the response ended, supplies that rule. For structured outputs (JSON shaped by a schema) and strict tool use (tools marked `strict: true`), check it before reading anything else:

- At `end_turn`, use the JSON output. Don't file a ticket from JSON under any other stop reason.
- At `tool_use`, run the tool calls. Ride credits are issued only here.
- At `schema_enforcement_failed`, the response didn't match the schema. Discard it and retry a limited number of times.

Amazon Bedrock returns an error for such a mismatch instead of that last stop reason.